A leading `global.` distinguishes the two identifiers that select Claude Opus 4.8 on Amazon's Bedrock service. Requests made through Amazon Bedrock (bedrock-runtime) need the longer form, written in full as `global.anthropic.claude-opus-4-8`. For Amazon Bedrock otherwise, the identifier begins directly with the `anthropic.` prefix, so the model ID there is `anthropic.claude-opus-4-8`.